**Q: I'm reading the Claude Cookbook's Pinecone notebook and it keeps calling `get_completion`. Is that an SDK method? Which model is it hitting?**

It is a helper function that the notebook defines itself. "Retrieval-augmented generation using Pinecone" (February 18, 2024) was written for the older claude-2.1 model and uses the `anthropic` Python package. It creates the client with your API key, sends the prompt string through `client.completions.create` with `max_tokens_to_sample=1024`, and returns the response's `completion` attribute.

```python
import anthropic

client = anthropic.Anthropic(api_key=ANTHROPIC_API_KEY)

def get_completion(prompt):
    completion = client.completions.create(
        model="claude-2.1",
        prompt=prompt,
        max_tokens_to_sample=1024,
    )
    return completion.completion
```

The recipe calls this helper twice, once to generate search keywords and once to answer the user's question.